**I like consistent naming, so I'm planning to prefix all our EFS-related IAM roles with `anthropic-efs-`. Any downside?**

A big one: those roles would be locked out. The bucket policy of an Enterprise Frontier Safeguards (EFS) S3 bucket refuses every IAM role whose name starts with `anthropic-efs-`. The only exception is roles in the bucket's own AWS account that have no path and whose names start with `anthropic-efs-`, then the setup's 20-character digest (made from `organization_id`, `user_profile_id` and `bucket_name`), then a hyphen.

For any role of yours that needs the bucket, including the one that runs Terraform, keep `anthropic-efs-` out of both its name and its path.